The competitive-brief skill, part of Anthropic's product-management plugin in the GitHub repository anthropics/knowledge-work-plugins, includes steps for analyzing win/loss data, meaning the records of why deals were won or lost. It says to track the reasons for wins and losses over time and check whether the patterns are changing. It also says to segment results by deal type: enterprise vs SMB, new vs expansion, and industry vertical. A further step is to identify the top 3-5 reasons for wins and for losses.